`/teaser` and `/buyer-list` are two commands in Anthropic's Investment Banking Plugin, from the anthropics/financial-services repository, and each takes a company as its argument:

```
/teaser [company]
/buyer-list [company]
```

The first produces a one-page company teaser that is anonymous. The second builds the buyer universe for the company, covering both strategic and financial buyers.